**Q: So the Claude Security plugin finds a mix of settings where some check doesn't run. Does that go straight in as a finding, or is there filtering?**

A: There is filtering. In the configuration interaction audit, stage 3 of the plugin's attack-surface-analysis skill for Claude Code, every option assignment where enforcement does not run, or runs vacuously (the check executes but is made trivially true), is a candidate.

Two groups are then screened out: assignments involving a self-describing disable switch for the feature, and combinations whose joint effect is known because it is rejected, warned about or documented. For each survivor, the audit computes the minimal disabling set. An implicit disabling finding needs a set of two or more options, so no single option's value produces the effect alone.